`/variance-analysis` is a skill included in the Finance plugin for Claude Cowork. It breaks financial variances down into their drivers, the factors behind each change, and pairs them with narrative explanations and waterfall analysis. The skill arrives already knowing how to compare one period with another and how to structure variance commentary, so a finance team has a working starting point as soon as the plugin is added.